**Q: I work on the payer side. My assumption is that Claude's appeals use case is only for providers fighting denials, and that it sends out decisions by itself. Correct?**

Both parts are mistaken. Anthropic's healthcare solutions page says Claude helps providers build stronger appeals and also helps payers process them faster, noting that denied claims cost everyone time and money.

On the second point, the page's sample appeal review (illustrative data, for a lumbar spinal fusion) checks each policy criterion against evidence, such as 18 physical therapy sessions against a requirement of at least 12. It recommends approving the appeal, but it is labeled "Generated by Claude | Requires reviewer sign-off before member notification."